**Q: I pasted our moderation policy into a Claude prompt and asked for approve or reject. The demo went great. Can I ship it?**

A good demo is expected, but the Claude Cookbook guide "Content policy enforcement with Claude" warns that this design causes trouble at production volume, in three ways. First, one piece of content can be approved on one run and rejected on another. Second, the only explanation for a rejection is whatever prose the model produced that time. Third, changing the policy means editing a prompt, which nobody can properly review. The guide's alternative has Claude compile the policy into JSON rules and extract typed fields from content, while a rule engine with no model in it decides the verdict.